The beta header `managed-agents-2026-04-01` is the header for Claude Managed Agents, and it covers self-hosted sandbox workers. These workers are processes that you deploy to claim sessions from a queue and run their tool calls. The feature has beta status on two platforms: the Claude API and Claude Platform on AWS.